# Worked example: setting connector permissions for a support role on Claude Enterprise

An administrator of a Claude Enterprise organization is building a custom role named "Support" and wants to decide how it uses Jira, a connector that an Owner has already added under Organization settings > Connectors.

Connector permissions determine which connectors a role can use and which tools on those connectors. Setting them is optional, and a role falls back to default behavior if they are left alone. The administrator goes to Organization settings > Roles, opens the role and selects the Connectors tab beside Permissions.

At the top of the tab is an All connectors row. Beneath it is one row for every connector the organization has added, each with a dropdown. Two of the options expose the same tools but differ in approval:

- **Always allow** makes every tool on the connector available, and members may set their own approval to "Always allow."
- **Needs approval** also makes every tool available, but members confirm each call.

The dropdown also offers "Blocked," which hides the connector from the role, and "Custom," which sets tools individually.

The support team uses Jira all day and doesn't want to confirm every call, so the administrator sets the Jira row to "Always allow." That grant still operates within the organization-wide tool policy and cannot widen past it.

Before clicking "Save," the administrator reopens every other tab. New roles start with permissive defaults, and checking each tab during creation or editing keeps unintended permissions out of the role.